# Questions and answers: who and what is running when a Claude Code hook fires

A hook is a handler that Claude Code runs on a lifecycle event, passing it JSON input. These answers cover the fields that describe the agent, the model and the effort level.

**Can a script tell which agent triggered it?**
Yes, through two fields. `agent_type` gives the agent's name, such as `"Explore"` or `"security-reviewer"`. `agent_id` uniquely identifies the subagent or in-process teammate in which the hook fired.

**When is `agent_type` included?**
It appears in two situations: the session was given an agent with `--agent`, or the hook is firing inside a subagent.

**What if both are true at once?**
The subagent's type takes precedence. A hook firing in an `Explore` subagent reports `"Explore"` whatever value the session's `--agent` option had.

**Which event should watch for model changes?**
Use `PostModelSwitch`. A `SessionStart` hook can receive a `model` field, but following the model as it changes during the session is the job of a `PostModelSwitch` hook.

**My `PostModelSwitch` script looks for `model`. Is that right?**
Read `from_model` and `to_model`. Both `PreModelSwitch` and `PostModelSwitch` receive that pair instead.

**Why does `effort.level` differ from the level I selected?**
The `effort` object, sent on models with effort for events with a tool-use context such as `PreToolUse` and `Stop`, reports the effort level in its `level` key. If the model doesn't support the level you chose, the key holds the level that actually ran.

**I just changed the effort level and the hook already shows it. Has it taken effect?**
Not necessarily. A level you changed can appear in `effort.level` before it starts.